**Q: I want a counter like "14 workers finished, 12 returned results" for a workflow run. What should I count?**

The first number is available and the second isn't. For a dynamic workflow run in Claude Managed Agents (beta), count `session.thread_status_terminated` events for the run's threads on the primary stream. That event is the signal that a run's thread is done. Leave `idle` threads out of the tally, because a run's thread with status `idle` can still continue.

The terminated event says nothing about whether the thread returned a result, and no event records a thread's result going to the workflow. Label the counter "done" and avoid wording such as "returned" or "succeeded", which these events can't support.